Most turns in an incident-review assistant are simple timeline questions, but the final root-cause write-up deserves more work from the model. The developer raises the top-level `output_config.effort` for that one request and loses the cached log history, because on the Claude API an effort change always invalidates the messages cache.

The cache-preserving route is a system message with empty content, added inside `messages` after the cached prefix, with the desired level in place of the dots:

```
{"role": "system", "content": [], "output_config": {"effort": ...}}
```

It is a beta behind the header `mid-conversation-output-config-2026-07-01`. Supported models are Claude Fable 5.1, Fable 5.2, Mythos 5.1, Mythos 5.2, Opus 5, Opus 5.5, Opus 5.6, Sonnet 5.5, Sonnet 5.6 and Haiku 5.5 (thinking on only). That list is shorter than the one for ordinary mid-conversation system messages; Claude Opus 4.8 and Fable 5, for instance, are absent.